At a logistics company, five teams build separate tools on Claude, and several have switched on the premium quicker-output option. A platform engineer asks each team to export logs monthly and pastes them into a spreadsheet to work out how much that option is used and what it costs.

The option is fast mode, set with `speed: "fast"` in the Messages API on models such as Claude Opus 5.5, and it is billed at premium pricing. To track fast mode usage and costs across an organization, Claude Platform offers the Usage and Cost Analytics API. It fits because the question covers the whole organization. The `usage.speed` field on a response, which reads `"fast"` or `"standard"`, answers a narrower question about a single request. The engineer can turn to the Usage and Cost Analytics API instead of collecting logs team by team.